# Zero data retention on Claude Models on Google Cloud (Google managed)

A company that builds on Claude can offer zero data retention (ZDR) to its own customers, called end customers, after it accepts Anthropic's Platform Zero Data Retention terms. On the models that the eligibility check covers, end customers who aren't eligible must get standard data retention. Claude Models on Google Cloud (Google managed) separates the two groups by Google Cloud project, and ZDR spreads widely there.

ZDR can cover every project linked to the company. That includes projects that the company or Anthropic links after the terms are accepted. It might also extend to models outside the terms, and a project's data retention setting in Google Cloud might not stop it. The company can't undo ZDR on this platform, and its Anthropic account team might be unable to reverse it too.

Two routes keep ZDR away from requests that shouldn't get it.

**A new project.** Create one for those requests, such as requests from ineligible end customers to covered models. Configure it to meet the 30-day data retention requirement of the models it uses, and ask the account team to keep ZDR off it. Leave it unlinked in the Verification Portal until they confirm.

**An already linked project.** This route is available before the terms are accepted. Ask the account team to keep ZDR off the linked project that these requests use. The entire project then has to meet the same 30-day requirement, and acceptance waits until the account team confirms.

For eligible traffic, access must be checked before anything moves. On the Google managed platform, as on Amazon Bedrock and Microsoft Foundry, the Anthropic account team confirms that access is on. The do-it-yourself check of retention settings plus a test request belongs to the other platforms.